A genealogy hobbyist summarizes old letters from the terminal with the `ant` CLI. His shell already exports `GOOGLE_CLOUD_PROJECT` for other Google tools, and he added `--google-cloud-base-url`, yet the CLI isn't using his Google Cloud subscription.

Neither value switches it over, separately or combined. The `ant` CLI uses Claude Models on Google Cloud (Anthropic managed) once the project, workspace ID or location is set. The flags are `--google-cloud-project`, `--google-cloud-workspace-id` and `--google-cloud-location`. The CLI also picks up these variables:

```bash
export ANTHROPIC_GOOGLE_CLOUD_PROJECT="my-project-id"
export ANTHROPIC_GOOGLE_CLOUD_WORKSPACE_ID="wrkspc_01AbCdEf23GhIj"
```

He should also update `ant` to the latest version. A version without support for this offering ignores the `ANTHROPIC_GOOGLE_CLOUD_*` variables, then either sends the request to the Claude API with another configured credential or fails with an authentication error.